A maintainer of a chess-coaching bot is updating the project wiki. One entry explains how data is handled when Claude returns schema-shaped JSON. The bot also gives Claude a move-lookup tool with `strict: true` set on it, and the maintainer wonders whether that needs a separate entry with different terms.

It does not. Setting `strict: true` on a tool is called strict tool use, and it runs through the same grammar pipeline as structured outputs, the feature that makes Claude's response follow a JSON schema sent with the request. The qualified Zero Data Retention (ZDR) terms of structured outputs cover it too:

- Prompts and Claude's outputs are not stored.
- Only the JSON schema is cached, for up to 24 hours since last use.
- Restrictions apply to Covered Models.

A single wiki entry with those three points describes both features.